# Before and after: replacing the default permission policies

Enabling the agent toolset in Claude Managed Agents (beta, header `managed-agents-2026-04-01`) without setting policies leaves it on `always_allow`, so every call runs with no approval. This Python definition for an internal scripting agent sets each policy explicitly:

```python
tools = [
    {
        "type": "agent_toolset_20260401",
        "default_config": {
            "enabled": False,
            "permission_policy": {"type": "always_ask"},
        },
        "configs": [
            {"name": "read", "enabled": True,
             "permission_policy": {"type": "always_allow"}},
            {"name": "grep", "enabled": True,
             "permission_policy": {"type": "always_allow"}},
            {"name": "edit", "enabled": True,
             "permission_policy": {"type": "auto"}},
            {"name": "bash", "enabled": True,
             "permission_policy": {"type": "auto"}},
        ],
    }
]
```

`read` and `grep` keep `always_allow` because they only read sandbox files, and `glob` would be treated the same way. `edit` and `bash` get `auto`, as `write` would, so the server evaluates each call. Change `bash`, `write` or `edit` to `always_ask` if you cannot undo its changes outside the sandbox. Change `bash` as soon as the application relays end-user text.

Tools added later follow these recommendations:

- **`web_fetch`:** `auto`, because a fetched URL can carry data to its site.
- **`web_search`:** `always_allow`, or `always_ask` if the agent handles data you would not want in a query. Its `allowed_domains` list filters results and does not filter the query.
- **MCP tools:** `always_ask` in the toolset's `default_config`, so tools without a policy or added later by the server wait for approval, then `auto` per tool in `configs`. Data-changing tools whose changes outside the sandbox are irreversible get `always_ask`.
- **Custom tools:** their default is also `always_allow`, which forwards calls to your application unchecked. Use `auto`, or `always_ask` if effects cannot be undone or relayed text alone should not run them. Execute only allowed calls.